Tomás is a graduate student writing analysis scripts for his ecology thesis with Claude Code. A labmate asks why he would bother removing skills he rarely touches, since they seem harmless just sitting there. Tomás suspects they aren't free, but he can't say which of them are worth deleting, and he doesn't want to choose at random.

His suspicion is right. In Claude Code, every skill that loads takes up room in the conversation, so an unused skill still occupies context. The `/skill-doctor` command removes the guesswork from deciding what to cut: it lists which loaded skills go unused and what each one costs in context. Tomás types `/skill-doctor`, reads the list, and removes the skills it shows him he can do without.